**`"onFailure": "block"` for a Claude Code command hook**

`"onFailure": "block"` makes a command hook block the action when the hook itself fails. For Claude Desktop SSH sessions, an administrator adds it beside `"command"` in the hook defined in the remote machine's Claude Code managed settings. Test the setting after adding it.

```json
{
  "type": "command",
  "command": "/opt/claude-hooks/scripts/guard.sh",
  "onFailure": "block"
}
```